Mei runs Claude Code sessions on her company's own machines through self-hosted runners. After one long job was picked up again by a fresh process, she worried that a helper agent would keep building on edits it remembered making, even though those edits had never been pushed.

Claude Code 2.1.333 (November 30, 2026) addressed this for self-hosted runners. When a subagent is resumed by a new Claude Code process, on any runner, that release began giving the subagent a one-time notice that earlier unpushed file changes may be gone.

The notice goes to the subagent itself and appears once. It is a warning that the changes may be missing, so Mei still treats pushed work as the part she can count on after a resume.